**Nobody on my team touched our nightly deployment, but we received `deployment.archived` from Managed Agents. How?**

Check what happened to its agent. In Claude Managed Agents, `deployment.archived` fires on direct archival of a scheduled deployment, and it also fires as a result of the agent being archived or deleted. Someone cleaning up agents can therefore archive a deployment without opening it.

Scheduled deployments emit six lifecycle webhooks:

- `deployment.created` reports a new scheduled deployment.
- `deployment.updated` reports changed properties, such as an edited schedule.
- `deployment.paused` reports a pause.
- `deployment.unpaused` reports that the schedule resumes.
- `deployment.archived` reports archival by either route above.
- `deployment.deleted` reports permanent deletion, with no object left to fetch.

Subscribing to `agent.archived` and `agent.deleted` as well helps you trace the cause.